# Design note: stall recovery for Claude Code workflow agents

A Claude Code dynamic workflow is a script that coordinates subagents through `agent()` calls. Claude Code recovers a silent agent automatically, within fixed bounds.

**Detection.** The stall window is the length of time Claude Code waits for output from an agent before it ends that attempt. Two kinds of waiting are left out of the count: time spent on the agent's own tool calls, and time spent waiting for a usage limit to reset.

**Recovery.** The agent begins again from the same prompt, with no action needed from you. The `/workflows` view appends `(retry 1)` to its name and shows `attempt 2 (stalled)` in its detail. A restart does not undo earlier work on disk: edits that the stalled attempt made to files remain in place.

**Bound.** Five restarts is the maximum per agent, giving six attempts in total. Manual restarts with `r` draw on the same five. A stall on the sixth attempt fails the `agent()` call.

**Two separate timers.** The stall window is not the only thing that can end an attempt. A streaming idle watchdog, whose timeout is set by `CLAUDE_STREAM_IDLE_TIMEOUT_MS`, can end a silent response stream first. The error text tells the cases apart:

- `agent stalled on all 6 attempts` points to the stall window. Every attempt passed the whole window with no output, and a longer window is the remedy when the work is naturally that quiet.
- `agent lost its reply on all 6 attempts` points to the watchdog, so a longer stall window changes nothing.
- `agent abandoned after 6 attempts` reports mixed endings and lists them in order.